`web_fetch`, like its companion `web_search`, always executes on Anthropic's servers in Claude Managed Agents. Both belong to `agent_toolset_20260401`, the prebuilt toolset, and their location is the same in a `cloud` environment and in a `self_hosted` one. The file and bash tools behave differently, since a `self_hosted` environment hands those to the developer's own worker. That worker never runs a web search or a URL fetch for these two tools.